**Q: Finance is asking: when a Claude Managed Agents session checks with an advisor model, whose pricing applies? And when does that check happen?**

Consultations are billed at the advisor model's rates. They take place mid-turn: the agent asks the advisor for guidance, for instance on planning an approach or reviewing finished work, then continues doing the task itself. Only the session's primary thread can make these consultations, so subagent threads and the threads of a workflow run don't call the advisor. If any of your deployments run on Amazon Bedrock, this cost won't arise there, because advisor models are not available on that platform. The advisor is part of multiagent orchestration, which is in beta.